Splitting a company's revenue by location, Claude places the United States, Canada and Mexico under North America, and the UK, Germany, France and Other Europe under Europe. Asia-Pacific and Rest of World follow a similar structure. Every region reports its total, its percentage of total revenue and its year-over-year growth rate. The table built this way is Revenue by Geography, part B of Step 2 in the Task 2 financial modeling workflow of Anthropic's initiating-coverage skill, in the equity-research plugin of `anthropics/financial-services`.